Granting `org:admin` through Workload Identity Federation takes two matching settings on Claude Platform. The federation rule has `oauth_scope` set to `org:admin`, and the service account that the rule targets has `organization_role=admin`. Together they yield access tokens with full Admin API access, apart from a few requests. That covers resources such as organization members, invites, workspaces, and API keys, so scripts can administer the organization with a federated token.